# Worked example: a code-made call, a late result, and a user message

An application uses the Claude Messages API with programmatic tool calling and async tools. Earlier, Claude called a custom export tool, and the application answered with a running result, meaning that the call was still in progress. Now three things are pending:

- A `tool_use` block for a lookup tool, whose `caller` field names code execution. The run of Claude's code is unfinished.
- The finished export, ready to be sent as a late result (a result for an earlier call, delivered in a later request).
- New text from the user: "Also sort it by date."

**The lookup call.** The `caller` field shows that Claude's code made this call. Such a call can't be async, so the application sends a final result for it.

**The export.** It is a different call, and its late result may go in the same `user` message as the lookup's final result.

**The user's text.** While a run of Claude's code, a server tool call, or an MCP connector call is unfinished, the `user` message can hold nothing but `tool_result` blocks. The application stores the text and sends it once a response leaves none of these unfinished. The message therefore has two `tool_result` blocks and no text.

**A variation.** Suppose that the response instead has a `server_tool_use` block without a result and stops with `tool_use`, and that the lookup wasn't called from code. All of its `tool_use` blocks get answers in a single `user` message. The lookup's first result could now be a running result, and the export's late result could still come along. A call to the wait tool must not be held, and the user's text still waits.